**Q: How do I send a skill I made in Claude to two teammates, or to a whole department?**

On a Team or Enterprise plan, find the skill you created, click the three-dot menu (...) beside it, and select "Share." For your two teammates, choose specific people and enter their names or emails. For a department, you can pick a group your organization has already set up, but that option is Enterprise only and requires the Share with groups toggle to be on. Finish by clicking "Share."

Recipients see the skill in their skills list, grayed out until they enable it. One exception applies on Enterprise plans: a skill shared with specific people can arrive already turned on.